**Q: How does an agent call an authenticated service if the secret isn't in its sandbox?**

A proxy supplies it. Claude Managed Agents has vaults, which Anthropic says are designed to keep credentials out of the sandbox where the agent's code runs. For MCP tools and supported API calls, a proxy that sits outside the sandbox adds the credential to the request. Anthropic describes the proxy for those two cases, and the API calls have to be supported ones. Self-hosted Managed Agents, announced in private beta on November 12, 2026, adds another option: you can also store credentials in your own secrets manager.